**Q: New to this. A colleague says someone got an email asking them to be our "accountable officer" for a verification program. Would that invitation show up anywhere I can query?**

It shows up in the Compliance API activity feed, `GET /v1/compliance/activities`, as `verification_program_role_invite_sent`. This activity is recorded when a person is invited by email to hold a role in the organization's verification program.

Two fields describe the invitation. `program_slug` is the verification program that the role belongs to, and `role` is the role that the person was invited to hold. Its values are `"accountable_officer"` and `"unspecified"`. Role values may be added over time, so code that reads `role` should tolerate strings it hasn't seen. The activity also includes an `actor` and an optional `created_at`.